No file-reading tool may have been declared when a Claude conversation began, and simply putting one into `tools` later is an edit that the preserved-thinking check notices. What to do depends on the existing list. If it holds no non-deferred tool, move the file's text, delete all earlier thinking blocks and add a regular tool, all in one request. If it holds at least one, append the new tool with this flag:

```
defer_loading: true
```

Then announce it with a `tool_addition` block, a beta feature named `mid-conversation-tool-changes-2026-07-01`.